Three kinds of workflow, namely parallelization, chaining and routing, each get a lesson near the end of Claude Academy's course "Claude with Google Cloud's Vertex AI". Lessons on agents and tools, on environment inspection, and on how workflows compare with agents come after them. Learners find this material in the eighth module, whose name is "Agents and workflows".